A developer who exports `ANTHROPIC_WORKSPACE_ID` and runs the `ant` CLI on federation environment variables alone will find that the workspace never reaches the Workload Identity Federation token exchange. In the absence of a profile, meaning a named configuration file, `ant` leaves the variable out. Choosing a workspace takes two steps. First, write the `wrkspc_...` ID into the `workspace_id` field of a federation profile. Second, put that profile's name in `ANTHROPIC_PROFILE`.

```bash
export ANTHROPIC_PROFILE="staging-profile"
```